`onClosedCaptionMsgReceived` handles manual closed captions, the kind typed by someone the host assigns, in the Zoom plugin's Windows Meeting SDK captions example (`anthropics/knowledge-work-plugins`). Its parameters are `const zchar_t* ccMsg`, `unsigned int sender_id` and `time_t time`. When `ccMsg` is non-null, the method builds a `std::wstring`, prints the UTF-8 form after `[CC]`, and calls the stored caption callback `m_onCaption` only if one was set.

```cpp
if (ccMsg) {
    std::wstring wstr(ccMsg);
    std::string utf8 = wstringToUtf8(wstr);
    std::cout << "[CC] " << utf8 << std::endl;

    if (m_onCaption) {
        m_onCaption(wstr, sender_id);
    }
}
```